**What does Anthropic mean by a "linked cloud account"? I assumed they already knew which cloud accounts were ours.**

Anthropic can't tell on its own. When Claude is called from a cloud account, nothing shows Anthropic that the account belongs to your organization until you link it.

A linked cloud account is an AWS account, Google Cloud project, or Azure subscription that your organization has proved it administers. That proof lets the Anthropic programs you're approved for apply in that account. The Cyber Verification Program, one of the programs that give approved organizations more access, is an example. Linking only establishes ownership, so your organization still needs approval for each program.